Claude Sonnet is Anthropic's balanced model tier. It combines intelligence, speed and cost without pushing to an extreme on any one of them, and it works well for most production work. Among the three core model families, Sonnet falls between Claude Haiku, the fastest and lowest-cost family, and Claude Opus, the most capable but slowest and most expensive of the three. The current Sonnet model is Claude Sonnet 5, identified in API calls as `claude-sonnet-5`.